**Bitsight product help inside Claude: possible?**

Yes. The Bitsight MCP server, offered through the Bitsight plugin in the Claude marketplace, can search the Bitsight Knowledge Base for product guidance. The search happens inside the Claude conversation, so you don't have to leave the chat to look something up. In practice, someone reviewing findings or alerts with Claude who has a question about how a Bitsight feature works can ask it in the same conversation and have the Knowledge Base searched from there.